Halfway through a client project, freelance web developer Luca tries to log in to a remote MCP server from Claude Code and sees `OAuth callback port <port> is already in use`. He has several programs running and doesn't know which one is in the way.

Claude Code needs that port for the local listener that receives the OAuth sign-in callback, and the error message suggests a command that finds the process holding it. Luca substitutes the port number from the message:

```text
lsof -ti:<port> -sTCP:LISTEN
```

On Windows, the suggested command is different:

```text
netstat -ano | findstr :<port>
```

Once he has identified the process, he stops it or waits for it to finish. The failed sign-in then has to be started again, for example by running `/mcp` in Claude Code and selecting the server.